**I hash my outgoing Claude API requests and the hash flips on request 6. When did the bad edit happen?**

Before request 6 was sent. The client-side digest covers the three parts that preserved thinking binds on models like Opus 5.5+ and Claude Fable 5.2: a hash of the canonical `system`, of the name-keyed `tools`, and of `messages` up to each replayed thinking block. The request where that digest changed is the request after the edit. Inspect whatever your harness ran leading up to request 6, such as truncation, a re-rendered system prompt or a tool list that grew when a plugin connected. Logging the digest on every request lets you find this point even without the `anthropic-thinking-prefix-mismatch` header.